**Incident note: a hillclimb comparison with fewer cases than the eval set**

*Observation.* A team's eval set held 30 cases, yet the `PairedDelta` for variant `v2` against `baseline` showed `n` of 26 in the hillclimb `state.json` (state schema v2). A reviewer suspected that the adapter had lost rows.

*Investigation.* All 30 `Example` rows were present. Per-rep results sit inside each `Example`, in the required `results` field that maps a variant id to its `RepResult[]`. Four rows had never been run on `v2` and looked like this:

```json
{
  "id": "case-27",
  "prompt": "Summarize the ticket.",
  "results": {
    "baseline": [{ "scores": { "correct": 1 } }],
    "v2": []
  }
}
```

An empty array for a variant is allowed, so the file was valid.

*Cause.* A `PairedDelta` works one case at a time. It subtracts the reference's mean across reps from the variant's mean across reps, and `mean` is the average of those per-case differences. Only cases present in both variants count, and `n` reports how many there are. The four rows had no `v2` reps to compare.

*Related finding.* One further row had two `v2` reps, of which the second had been cut off:

```json
"v2": [
  { "rep": 0, "scores": { "correct": 1 } },
  { "rep": 1, "status": "truncated", "scores": {} }
]
```

This encoding is correct. The successful rep omits `status`, while the rep that is not `'ok'` carries it along with empty `scores`. Truncated rows are counted in the variant's "not scored" warning badge and never enter the means.

*Action.* The team ran `v2` on the four missing cases and rebuilt the report.